**How to encourage internal AI adoption, following Canva's approach**

These steps are drawn from Anthropic's customer story about Canva, the design and collaboration platform, which gave its employees Claude for Work. The quotations are from Samantha Garrett, who heads Canva's internal AI Solutions team.

1. **Offer several tools.** Canva chose to build an ecosystem of AI tools rather than lock in one vendor. Garrett said the company expected rapid developments in different tools, benefiting different groups, and wanted to leave room for experimentation.

2. **Let teams start before the answers are settled.** Garrett's advice is to encourage teams "to experiment and learn as they go in a space that's changing so quickly," instead of waiting for all the answers. She said she had never before seen new technologies adopted so quickly or integrated so meaningfully into day-to-day work.

3. **Give employees a place to share results.** Canva has internal Slack channels for AI success stories. According to Garrett, people regularly post videos showing "here's this cool thing I did with Claude."

4. **Teach the skills.** Canva University, Canva's internal education team, assembled "AI school" content so that employees could learn and implement AI.

5. **Make context reusable.** Canva's product managers and designers keep product design styles, principles and philosophies in Claude's Projects feature. These reusable workspaces act as design knowledge repositories and support consistent outputs. Garrett said this lets people from non-design backgrounds express concepts in a completely new way.

The story says that the sharing and teaching efforts contributed to a reported usage figure: 65% of Canva team members said they use AI to increase productivity and effectiveness either "everyday" or "often."